# Budget review notes: background jobs orchestrated by Claude Fable 5.2

These notes answer the points raised about a service that runs multi-hour repository maintenance with Claude Fable 5.2 directing subagents, the helper models that receive delegated work.

**On the choice of model.** No engineer reads these jobs while they run. Claude Fable 5.2 handles long-running asynchronous tasks well, and Anthropic recommends it for work where frequent updates aren't needed. Early testers also reported good results when it served as planner and orchestrator for other models.

**On the value of delegating.** Many of the jobs split into independent pieces, and delegation can speed up work that runs well in parallel. The drawback is financial, since subagents can account for a large part of what a session costs. The first action item is to find out which model the subagents use by default.

**On forecasting the number of subagents.** No fixed rate exists, because Claude Fable 5.2 delegates according to its harness (the surrounding code, tools, and prompts) and its tasks. Anthropic observed both extremes. Short tasks with a minimal subagent tool rarely led to a subagent, whereas an agentic coding product with prompts that invite delegation saw the model delegate readily. The forecast should come from the service's own sessions.

**On raising effort.** Effort is the level that sets how much the model thinks, how many tool calls it makes, how long a turn takes, and how many tokens it uses. The default for Claude Fable 5.2 on the Claude API is `high`. At higher levels such as `xhigh` and `max`, Anthropic saw Claude Fable 5.2 start subagents in an agentic coding product to review its own work. Claude Fable 5.1 did not do so on the same tasks, so figures gathered on that model may not include such review subagents.